# Annotated Template: Filling In a Caching Estimate for a Claude API Workload

A savings ceiling is the most that one cost lever could save on a workload. This template covers the ceiling for prompt caching on the Claude API, with a note on how to fill each field.

| Field | How to fill it |
|---|---|
| Model | Name the exact model that serves the traffic. Two models need two rows. |
| Cacheable input | Count input that is shared and byte-stable across requests. Unique per-request payload can never cache. |
| Tokens sent after caching | Enter the same figure as before caching. |
| Cache-read rate | Copy it from the Pricing page for the model in the first field. |
| Cache write rate | Confirm it on the Pricing page before calculating. |
| Cost to validate | Enter the expected spend on the baseline run and the validation pass. |

**On tokens sent.** Caching leaves the volume of each request alone. The agent still transmits its entire conversation every turn, and the saving comes from cached tokens being charged at the cache-read rate.

**On the read rate.** A cache read costs a small fraction of base input, and the fraction is not the same for every model. A rate borrowed from another model can make the estimate wrong.

**On quoted multipliers.** Cache write rates and the batch discount that appear in a guide or an old spreadsheet were current when someone wrote them down. Check them against the Pricing page first and compute the ceiling second.

**On validation.** Both the baseline and each lever's validation pass call the model, so both are billed. Get each run explicitly approved beforehand at its expected cost, or get one measurement budget approved that covers them all.